# Decision record: trimming response time in an internal research tool

**Problem.** Our tool calls Claude Fable 5, Claude Opus 5 and Claude Opus 4.8 through the Messages API, all at `high` effort. Users say that answers are correct but slow, and that Claude Opus 5's are too long. Effort (`output_config.effort`) sets how many tokens a model spends, so we reviewed it model by model.

**Claude Fable 5: lower it for routine work.** A task that completes but takes longer than needed is a reason to reduce effort on this model, and so is wanting a quicker, more interactive style. Its lower settings still perform well and often exceed what prior models delivered at `xhigh`. Routine lookups move to `medium`, with `low` also an option. Most tasks stay at `high`, and `xhigh` is kept for the most capability-sensitive workloads.

**Claude Opus 5: lower it widely, guided by evals.** `low` and `medium` are this model's primary lever on token cost and response time, and we will apply them liberally wherever our evals show that quality holds. The model supports all five levels. `xhigh` remains available for demanding coding and agentic work, and `max` for a task that justifies unconstrained token spending.

**Claude Opus 5 reply length: fix it in the prompt.** Effort changes how much this model thinks and does not dependably shorten what users read. We will add an instruction such as "Answer in five sentences or fewer."

**Claude Opus 4.8: hold at `high`.** Its analysis work is intelligence-sensitive and neither coding nor agentic, which is where `high` belongs. We will move to `medium` or `low` only after measuring that the lower level keeps quality.